The Early Reachability Audit, stage 2 of attack-surface-analysis in the Claude Security plugin for Claude Code, has one area that no other stage of the pipeline covers: code that is used, intended and cannot be gated. A credential parser is an example, since identity cannot be checked without parsing the credential first. Such code has to stay reachable early, so it can only be audited, in proportion to its exposure.